A file can begin downloading during a click and finish while a later screenshot is being taken. To describe that asynchronous life across results, the browser use tool on the Claude API (`browser_toolset_20260801`) defines separate events for start, completion and failure: `download_started`, `download_completed` and `download_failed`. An application places them in the `state_changes` array of a `browser_state` block. What ties a start on one result to its ending on another is a value the application chooses, such as `"dl-1"`, called the `download_id`.